**I turned on CloudTrail data events for our EFS bucket, expecting every removed object to be logged. Some vanish with no event, and others are tiny files I never created. Explain?**

CloudTrail data events on an Enterprise Frontier Safeguards (EFS) bucket record each delete that a role makes, naming the role and its source identity. Lifecycle expiry is not among those events, so objects that age out leave no entry there.

The tiny files most likely come from "Test setup" and later checks. These read the bucket's configuration, try the roles (some tries are meant to be refused), and write, read and delete one small object under `verify/` or `safeguards-data/verify/`. The check for transcripts writes and deletes one under `transcripts/test-setup/`.